When you want Claude to find a bug or look over your code in the Claude apps, and you want your plan's messages to go further, send the relevant code whole. The number of messages you can send varies with your Claude plan, so it helps to need fewer follow-ups. For code reviews and debugging, the recommended practice is to include the entire relevant snippets together in one message.